**Q: Messy lab meeting notes, to-dos buried everywhere. Simple Claude skill for that?**

Try the "action list", one of the well-scoped examples in Claude Academy's AI Fluency for Scientists (beta) course. A skill is a set of written instructions that Claude opens when a job matches it, and this one is short:

```
From these meeting notes, list each action, its owner and its due date. Write "unassigned" rather than guess.
```

The instruction to write "unassigned" asks Claude to mark a gap instead of making something up. The skill is useful because you need it after every meeting, and pulling items out of messy notes is something an AI does well. It is verifiable too: you were in the room, so you can tell what is missing from the list.